**I'd like people to type something like `/ask` in Zoom chat and get an answer from Claude. Which Zoom API should I build that on?**

Use the Zoom Chatbot API, which sends messages as a bot. The Zoom Plugin's API Selection Guide (Anthropic's knowledge-work-plugins repository) recommends it for integrating LLMs such as Claude or GPT and for handling slash commands like `/weather`. Its other recommended uses are building an interactive chatbot, rich message formatting with cards, buttons and forms, responding to button clicks or form submissions, and scheduled notifications. The guide's AI assistant example matches your idea:

```
User: "/ask What's the weather?"
Bot: "The weather in San Francisco is 72°F and sunny."
```